**Comparison: stored knowledge and models in the ToolUniverse library**

Through the ToolUniverse MCP integration, a desktop extension in the Claude Desktop App, Claude can reach more than 600 vetted scientific tools. The library is meant for exploring large hypothesis spaces, comparing rival hypotheses and iterating through fast-to-slow cycles of analysis. For biology, it helps to separate the resources that hold records from those that predict, search or compute.

| Holds records | What it contains |
|---|---|
| UniProt | Protein knowledge |
| RCSB PDB | Protein structures |
| Ensembl | Genomic data and annotations |
| NCBI databases | GenBank, RefSeq, SNP database |
| Gene Ontology | Annotations of biological process, function and location |
| ChEMBL | Bioactive molecules and drug discovery data |

| Models and workflow tools | What it does |
|---|---|
| ESM | Protein language models |
| TranscriptFormer | Single-cell foundation models |
| AlphaFold | Protein structure prediction |
| BLAST | Sequence similarity searching |
| ADMET-AI | Drug property prediction |
| ChemTools | Chemical informatics utilities |
| Visualization tools | Molecular and data visualization |

Protein structure shows the contrast well. RCSB PDB is a database of protein structures, whereas AlphaFold predicts a structure. Drug work has a similar pair: ChEMBL stores bioactive molecules, and ADMET-AI predicts drug properties. ESM and TranscriptFormer are the two biological foundation models, the first for proteins and the second for single cells.

All of these are external resources. ToolUniverse integrates them and disclaims responsibility for their accuracy, completeness and continued availability.